Mei runs IT for a small game studio. She has learned that her usual admin key is the wrong credential for managing the rules that admit outside workloads, and her question is simple: where does the right one come from?

The Claude API's federation rule endpoints, the beta calls under `/v1/organizations/federation_rules`, need an OAuth access token that carries the `org:admin` scope. There are two places to get it. The first is a login command:

```
ant auth login --scope org:admin
```

The second is a workload identity federation (WIF) rule, which can also be the origin of an `org:admin` token.

Either route satisfies the requirement, provided the token has the `org:admin` scope. An Admin API key cannot stand in for it, because these endpoints do not accept that kind of key. Anthropic's guide "Manage WIF with the Admin API" covers the topic further.